# Troubleshooting: missing or empty data on a Compliance API local session

These entries concern local sessions read from the Claude Compliance API with `GET /v1/compliance/apps/sessions/local/{local_session_id}`.

**A session that loaded earlier now returns 404.** Retention is applied when the response is served. A session responds with 404 after all of its inference calls have aged out.

**`user.email_address` is null.** Either the user's account has been deleted, or the user is no longer a member of an organization the key may read. The `user` object, which is the authenticated user at the time of the session, is always set, and `user.id` always has a value.

**`workspace_id` is null.** The session is not attributed to a workspace. Attributed sessions show a tagged ID with the prefix `wrkspc_`. The child organization that the session belongs to is given separately, as a UUID in `organization_uuid`.

**`tags` is empty or out of date.** The field maps tag key text to tag value text, taken from the session's latest retained inference call. A changed tag appears only after the session's next call. An empty map means that the latest call had no tags, as with a call made in a project, or that the organization's tags aren't served.

**The messages stop before the session's end.** Check `truncated`, which defaults to false. It is true when a session exceeds the 100,000 inference calls that the service can return for one session. The messages endpoint then delivers only the earliest calls, up to that number. In this state `updated_at` is a lower bound on the latest call, and the list and retrieve endpoints can disagree on it.